# True or false: five claims about Security posture results

The Compliance API's Security posture endpoint returns a list of security controls, each with a `status`, a `rating` and an `attestation` (an object or `null`). Judge each claim before reading the answer.

**1. An automatic control rated `passed` has passed its check.**
False. Three statuses do mean a passing check: `passed` (the value meets the recommendation), `matches_profile` (it equals the recommendation) and `exceeds_baseline` (it is stricter). A fourth, `failed_check_accepted_risk`, is also rated `passed`, and there the check fails while an accepted risk is in effect.

**2. One status can appear with different ratings.**
False. The status gives the reason for the result and has one rating. Because values can be added, code counts an unfamiliar status by its `rating` and treats an unfamiliar `rating` as not Passed.

**3. The status `review` means that an attestation has expired.**
False. It describes an automatic control set more loosely than recommended. An attestation whose end date has come has the `state` `review_due`, which has no connection to that status.

**4. An attestation still counts during its end date.**
False. Its effect stops at 00:00 UTC on that date. The response includes no end date to compare against, so read `state`. A saved date is available as `review_date` on the attestation activity.

**5. A control can have an attestation while the `attestation` field is `null`.**
True. Failed (`control_failed`) attestations are always left out, as are Completed ones on automatic controls and all attestations on information-only controls. An accepted risk is `null` while the check passes on the accepted value. The Activity Feed also records the kinds that the response omits.